**Q: I'm new to this, and I don't get why Claude would ask how long a chore takes me when I use `build-agent` in the Small Business plugin. It doesn't change the steps, so why ask?**

The question fills the Time field of the capture checklist in the `build-agent` skill of Anthropic's Small Business plugin. That field records how long the task takes by hand, and the skill's capture guide calls it "the ROI number", meaning return on investment. The guide says Time is worth asking for explicitly, because a figure like "Two hours every Monday" is what the owner will repeat when someone asks whether the skill was worth it. It treats that number as worth keeping, so Claude is told to ask for it directly.